**Live app on the Claude API is failing. Who do I contact?**
*Solo developer here, real customers affected, and I've run out of ideas from reading docs. Is there someone at Anthropic I can actually reach?*

For production issues, contact support at https://support.claude.com/. Claude API error responses carry a `request_id`, such as `req_011CcnGfC9fELffo2EALu4Wd`, that identifies the failed request, so it's useful to note it along with the error message. If the failing call uses a beta, meaning an experimental feature enabled through the `anthropic-beta` header, the Claude Platform release notes are the place to look for updates to that feature. Help with the production problem itself comes from the support site.